**One NCR from start to finish: the order of work in ncr-writeup**

The ncr-writeup skill in Anthropic's Claude for Manufacturing plugin holds that a nonconformance report (NCR) answers four dependent questions in sequence: what was found, against which requirement, how many parts, and where they physically are. Its quick start turns those questions into stages.

**First, the finding.** Step 1 records the part and its revision, the production work order, the lot, the operation at which the problem appeared, the quantity found, the measured or observed condition, the person who found it, and the time with its timezone. The measurement is kept as recorded, with its gage. The calibration date is checked when one is available, because a lapsed calibration makes the measured characteristic a separate finding.

**Second, the requirement.** It is cited to a document and a locator.

**Third, the scope.** The suspect quantity is set and the reasoning is shown. The skill notes that the number is rarely just the single part somebody found.

**Fourth, location and containment.** The parts are located across all five locations, and containment is recommended for each location, ordered by urgency.

**Fifth, history.** Prior NCRs and CAPAs (corrective and preventive actions) are searched.

**Sixth, the customer.** If parts are at a customer, an escape notification is drafted.

**Last, the register.** A row keyed `<site>_<ncr_ref>` is written, and the site's Quality Register of open NCRs is updated.